Version v1.83.0 of the Anthropic Go SDK is the minimum for using Claude Models on Google Cloud (Anthropic managed) on the bare module path, the one without a `/v2` suffix. Such a project gets the beta client this way:

```bash
go get github.com/anthropics/anthropic-sdk-go
```

```go
import "github.com/anthropics/anthropic-sdk-go/googlecloud"
```

One path has to serve every SDK import. A project that combines bare-path imports with `/v2` imports doesn't compile.